**Which mechanism expires EFS data in Google Cloud Storage?**

*EFS beta, Google Cloud Storage bucket as customer-owned storage. Something has to age out the encrypted objects. What does it?*

Your bucket's own lifecycle rules handle that. The encrypted objects are Sealed Safety Data, which Enterprise Frontier Safeguards (EFS) writes to your bucket: prompts, responses, and model reasoning, encrypted in Anthropic's format. Your team can't read it, even in storage you own.

The lifecycle rules act on each object in two steps. They delete the object after it's 28 days old, and they permanently remove it at least a day later. This describes Google Cloud Storage buckets. With an Amazon S3 bucket on Claude Platform, Anthropic performs the deletion instead.